A molecular biology technician runs gene expression plates every week, and each colleague who exports the results names the spreadsheet columns differently. She wants one agreed layout for her qPCR runs.

The instrument-data-to-allotrope skill, part of the bio-research plugin in Anthropic's `anthropics/knowledge-work-plugins` GitHub repository, includes a flattening guide for turning hierarchical ASM JSON into flat 2D tables. It lists this standard column set for qPCR:

```
sample_id, target_name, well_position, ct_value, ct_mean, ct_sd,
quantity, quantity_unit, amplification_efficiency,
analyst, measurement_datetime, instrument_serial_number
```

The twelve names follow the guide's snake_case convention, and the unit for `quantity` gets its own `quantity_unit` column. Each measurement becomes one row, so metadata such as `analyst`, `measurement_datetime` and `instrument_serial_number` is repeated on every row. The technician can use these twelve headers, in this order, for each flattened qPCR table.